Python 3.10 is the minimum Python version for `anthropic` 1.x, the Python SDK for the Claude API. The minimum was raised as part of the move from 0.x to 1.x. A project that still runs on an older interpreter, such as Python 3.9, has to move to 3.10 or later to use a 1.x release.